A property manager keeps a rent workbook full of carefully styled tabs and working calculations. He needs a row added near the top, an unused column removed and an extra tab created, and he does not want to lose what is already there. For edits that preserve formulas and formatting, the xlsx skill in the excel-demo of anthropics/claude-agent-sdk-demos uses openpyxl's `load_workbook`:

```python
from openpyxl import load_workbook

wb = load_workbook('existing.xlsx')
sheet = wb.active  # or wb['SheetName'] for specific sheet

sheet.insert_rows(2)
sheet.delete_cols(3)

new_sheet = wb.create_sheet('NewSheet')
new_sheet['A1'] = 'Data'

wb.save('modified.xlsx')
```

`wb.active` returns the active sheet, and `wb['SheetName']` selects one by name. To work through every tab, a loop such as `for sheet_name in wb.sheetnames:` takes each one with `wb[sheet_name]`. `insert_rows(2)` inserts a row at position 2, `delete_cols(3)` deletes column 3, and `create_sheet('NewSheet')` adds a sheet.